**Reporting in the plant's own words**

One plant says "traveler" where another says "job" or "work order," and "cell" where another says "line" or "work center." So that every output uses the local terms, Claude for Manufacturing's data-consolidate skill directs Claude to the site's `Vocabulary` line inside the `## Plant context` block. Without a profile, the instruction is to fall back on canonical names, label them as canonical and not the plant's, and raise the question a single time per session rather than with each output. The skill that captures these terms in the first place is `onboarding`.